**Q: When I join a Zoom Video SDK session on Windows, I assume I set the audio connect option to true in the join settings so that sound starts right away. Is that how the sample does it?**

A: No, the VSDK_SkeletonDemo pattern sets it to `false`. As shown in the Zoom plugin for Claude, the app fills a `ZoomVideoSDKSessionContext` with the session name, puts the JWT in `token`, turns off the audio connection, and passes the context to `joinSession` on `sdk`, the initialized `IZoomVideoSDK` object:

```cpp
ZoomVideoSDKSessionContext ctx;
ctx.sessionName = L"session";
ctx.token = L"jwt";
ctx.audioOption.connect = false;
sdk->joinSession(ctx);
```

The plugin's samples guide advises connecting audio in a callback and not during the join:

```cpp
void onSessionJoin() override {
    sdk->getAudioHelper()->startAudio();  // Connect here
}
```